An invoice processing app makes Claude call its `record_invoice` tool on every request by naming that tool in `tool_choice`, the Claude API parameter that controls tool selection. The developer also wants Claude to reason through confusing invoices first, but these responses never contain a thinking block.

Forcing the call is the cause. When `tool_choice` is set to `any` or to a named tool, the response starts with the tool call, so no thinking block comes ahead of it.

To allow thinking, set `tool_choice` to `auto` and move the instruction into the prompt, saying when to call the tool. For this app the prompt could read: "After checking the line items and totals, call record_invoice with the result." A block still isn't certain on every request, because adaptive thinking skips reasoning when Claude can answer directly.